**`ecdsa_p256_sha256` and `ml_dsa_65` checkpoint signatures**

`ecdsa_p256_sha256` and `ml_dsa_65` are values of a key's `algorithm` field in the Compliance API's Access Transparency transparency log (beta), and the value determines the form of that key's checkpoint signatures. An `ecdsa_p256_sha256` key produces an ASN.1 DER ECDSA P-256 signature over the SHA-256 of the note body. An `ml_dsa_65` key produces an ML-DSA-65 signature, defined in FIPS 204, over the note body with an empty context string. The note body is every byte of the checkpoint before the blank line, including its trailing newline.